**Fastest route to a working browser agent**

*I have a demo in two days and have never automated a browser. A teammate says step one is learning an automation library. Is that really where to begin?*

Your teammate is describing the advanced route. For the browser and computer toolsets (beta) in Anthropic's Python and TypeScript SDKs, the recommended start is a driver published by a provider. A driver is the component that operates the browser or desktop, and with a provider's version an agent takes only a few lines of code. Writing your own, using a browser automation library such as Playwright, is meant for the case where no provider's driver fits your needs. Look at the providers' drivers first.